Skills for public company governance are described as still to come: the README says they are arriving in the next release, and its table of skills contains none assigned to that area. The area in question is the Public Company module of the Corporate Counsel Plugin, the `corporate-legal` plugin in Anthropic's claude-for-legal GitHub repository.